Where should the new bucket live? A news-archive search team has an existing AWS account full of article scans, and it could also request a fresh one. The bucket will receive safety data from the team's Claude workspace.

For customer-owned storage on Amazon S3, the Enterprise Frontier Safeguards beta feature that keeps a workspace's Sealed Safety Data in your own cloud account, Anthropic recommends the fresh account. The recommendation has two parts: the account is dedicated, with this bucket as its only one, and no other Anthropic organization has used it for customer-owned storage.

The account with the article scans misses the first part, since other buckets are already in it. It isn't ruled out, because using an account that holds other buckets is also possible. The dedicated account is the recommended choice, and the shared one is an allowed alternative.